Electronic data capture (EDC) guidance in the clinical-trial-protocol skill of Anthropic's `anthropics/life-sciences` repository tells Claude to specify the electronic case report form (eCRF) system by name, for example "Medidata Rave" or "REDCap", or to state "TBD". Access is web-based and role-based. Case report form timelines are left as `[X]` placeholders with example values: data entered within 3-5 business days of a visit, and queries answered within 5 business days.